**A few lines of setup for a museum label writer**

A natural history museum drafts exhibit labels with an agent that has a label-formatting skill. The Python developer holds a claimed work item, `work`, and an API `client`. She needs the skill on disk and a tool list ready.

For self-hosted Claude Managed Agents workers (beta), the Python SDK's `AgentToolContext` is an async context manager that defines the working directory and can download the session's skills. The tool list is built inside the block:

```python
from anthropic.lib.tools.agent_toolset import (
    AgentToolContext,
    beta_agent_toolset_20260401,
)

async with AgentToolContext(
    workdir="/workspace", client=client, session_id=work.data.id
) as env:
    tools = beta_agent_toolset_20260401(env)
```

With this `workdir`, each skill lands in `/workspace/skills/<name>/`. The `tools` value holds the standard `bash`, `read`, `write`, `edit`, `glob` and `grep` implementations, ready to pass to `client.beta.sessions.events.tool_runner()`.